**Lab: an inventory workbook from request to disk**

This exercise uses the Anthropic Python SDK, the model `claude-opus-5-6` and `xlsx`, Anthropic's pre-built Agent Skill for Excel files. A Skill is a folder of instructions, scripts and resources that runs in the code execution environment of the Claude Messages API.

```python
client = anthropic.Anthropic()

response = client.messages.create(
    model="claude-opus-5-6",
    max_tokens=4096,
    container={
        "skills": [{"type": "anthropic", "skill_id": "xlsx", "version": "latest"}]
    },
    messages=[
        {"role": "user", "content": "Create an Excel inventory tracker for a bike shop"}
    ],
    tools=[{"type": "code_execution_20250825", "name": "code_execution"}],
)

for item in response.content:
    if item.type != "bash_code_execution_tool_result":
        continue
    if item.content.type != "bash_code_execution_result":
        continue
    for file in item.content.content:
        file_metadata = client.files.retrieve_metadata(file_id=file.file_id)
        file_content = client.files.download(file_id=file.file_id)
        file_content.write_to_file(file_metadata.filename)
```

The script covers four stages.

1. **Creation.** The `container` entry selects the Skill and the `tools` entry enables code execution, which Skills require. The Skill writes the workbook while code executes.
2. **Identification.** Each created file gets a `file_id` inside a code-execution tool result block. The loop keeps items of type `bash_code_execution_tool_result`, confirms that the nested content has type `bash_code_execution_result`, and walks `item.content.content`, whose entries are `bash_code_execution_output` blocks carrying the IDs.
3. **Download.** `client.files.download` fetches the content from the Files API, and `client.files.retrieve_metadata` supplies the filename.
4. **Storage.** `write_to_file` saves the workbook under that name. An application could process the content here instead of saving it locally.

As a check, print `file_metadata.filename` after the write and look for a file of that name on disk.